**Just upgraded from Free so I can use Claude for Outlook. How do I get past the stuck sign-in?**

Sign in again from the Claude pane in Outlook. The button to select depends on what the pane shows:

- "Start over", if your sign-in code has expired.
- "Continue in browser", if your code still shows.
- "Log in", which is the other way to begin signing in.

The wording differs in one client. In new Outlook on Windows, "Continue in browser" reads "Continue in a new window", so look for that label there. The earlier attempt could not finish because Claude for Outlook is not available on the Free plan. It is included with Pro, Max, Team, and Enterprise.